**Reporting "task complete" to a user at the right moment**

A dashboard that shows "task complete" for a Claude Managed Agents session (beta) needs care in reading the status. Successful work brings the agent back to waiting for input, yet the agent can also be in that state with a workflow run still open, so the state is not proof by itself. Its name is `idle`. The ended state arises only when the session is archived or hits an unrecoverable error; that one is `terminated`, and it doesn't signal completed work.